**Q: Our Claude-based recommender will keep getting new options over time. Which design holds up as the list grows?**

Consider a parallelization workflow, in which each option is evaluated by its own specialized Claude request, the requests run simultaneously, and a final aggregator request compares the results. It scales well because adding new options or criteria doesn't complicate the existing sub-tasks. In a material designer app that already evaluates metal, polymer, ceramic, and composite, supporting another material type means adding a sub-task with its own prompt. In an all-in-one design, the extra criteria would go into a single prompt that is already enormous and can confuse Claude.